# Exercise set: reading data from the Claude Tag API over raw HTTP

These problems assume cURL calls to the Claude Tag API, a beta available only to Claude Enterprise organizations.

**1. A script must send 300 `GET` requests. The read budget is full and nothing else is using it. Roughly how many fit in the burst, and how long do the rest take?**

Reads allow a burst of 120 per organization and refill at 2 per second. The other 180 need about 90 seconds. Sending them faster produces `429 Too Many Requests`.

**2. The third page of a channel list is empty, yet `next_page` holds a value. Is the list complete?**

It isn't. A page of channels can hold fewer channels than the limit, or none, while a cursor remains. Send that value untouched as `page` and continue until `"next_page": null`.

**3. On page two the script flips `include_inherited`, the parameter that selects stored or inherited values. What comes back?**

A `400`. Apart from `page`, query parameters have to stay fixed for the whole traversal.

**4. One `GET` fails with `anthropic-ratelimit-requests-remaining` in its headers, and another fails without it. What differs?**

The first was checked against the read budget. From that point a response of any status carries `anthropic-ratelimit-requests-limit`, `anthropic-ratelimit-requests-remaining` and `anthropic-ratelimit-requests-reset` for the budget concerned. The second was refused earlier, for example because of a wrong key, scope or headers, or because the organization doesn't have the API and every request returns `404`. An access error, given to an organization that isn't enabled for changes or has a restricted compliance configuration, also lacks the three headers.